`excludeDefault` is the field of Claude Code's `spinnerTipsOverride` that hides the built-in spinner tips. With `true`, only your own tips rotate while Claude works. A fallback prevents an empty spinner: when none of your tips can be loaded, for example because `tipsFile` doesn't exist or every entry is invalid, the built-in rotation stays. Claude Code honors the field from user settings, the `--settings` flag and managed settings, not from project or local settings.

```json
{
  "spinnerTipsOverride": {
    "excludeDefault": true,
    "tips": ["Run /review before opening a PR"]
  }
}
```